Students in Dr. Okafor's data course keep running her Claude Code plugin's slash command without the input it needs. She wants them to see what to type, and which part they can skip.

The `argument-hint` field in the command's frontmatter does this. According to the example-plugin in anthropics/claude-plugins-official, it gives hints for command arguments that are shown to the user. The plugin's example command writes it as:

```yaml
---
argument-hint: <required-arg> [optional-arg]
---
```

In that example, angle brackets surround the required argument and square brackets surround the optional one. Dr. Okafor can follow the same pattern with her own argument names, placing the one students must supply in angle brackets and any extra in square brackets.